**SCIM `/Users` and `/Groups` lists in Claude for Government**

The `/Users` and `/Groups` lists of directory sync (SCIM) in Claude for Government were capped by a breaking change in release 2026.11.12.1. Each request returned at most 1,000 records from then on, even when the caller sent no `count`. That release also left `groups` out of `/Users` responses. Group membership and group mappings were unaffected by the omission.